Whether a call to Claude Models on Google Cloud (Google managed) streams determines how its URL ends. Both kinds of call go to a Google Cloud Agent Platform endpoint. A streaming request is addressed to a URL finishing in `:streamRawPredict`, while a request that does not stream is sent to one finishing in `:rawPredict`.